Getting a project-enabled Claude Code plugin onto your machine takes one shell command and one session command. First install it at project scope, naming the plugin and its marketplace (the catalog Claude Code installs it from):

```shell
claude plugin install <name>@<marketplace> --scope project
```

Afterward, run `/reload-plugins` inside the session, and `/plugin` lists the plugin under **Installed**. These two steps clear the **Errors** tab entry that reads `Plugin "<name>" is on in project settings but isn't installed here`.